A recipe app's traffic to Claude jumped three weeks ago, and nobody can explain it. The team's logs rolled over after seven days. The developer wants a better record next time, and wants to know who sets the rules for the data.

Claude in Amazon Bedrock emits logs to two AWS services, CloudWatch and CloudTrail. Anthropic recommends retaining activity logs on at least a 30-day rolling basis, to understand usage patterns and to investigate potential issues. A 30-day window would have reached back to the jump, while seven days did not, so the fix is to extend retention to 30 days or more.

Data handling for Claude in Amazon Bedrock is governed by Amazon Bedrock. The details are in AWS's Data protection in Amazon Bedrock page, which is the place to check how data is handled.